Life sciences research and development work, from target discovery through systematic evidence assessment, is the setting that one Claude marketplace plugin was built for. Its listing claims that agents using the server can survey evidence quickly, compare what different studies found and bring out key data points, with no manual review of the literature required. The plugin making these claims is Elicit, which searches and analyzes scientific papers.